**What fields are on the Managed Agents webhook registration form, and what are the rules for each?**

Registration happens in the Console under Manage -> Webhooks and involves three fields:

| Field | Rule |
|---|---|
| URL | It must use HTTPS on port 443, with a publicly resolvable hostname. |
| Event types | You subscribe per `data.type`, the payload field that names the event, such as `session.status_idled`. |
| Signing secret | It starts with `whsec_`, is 32 bytes, and is shown once at creation. |

An endpoint receives only the event types it is subscribed to, so select every type your handler acts on. Store the signing secret when it appears, because your server needs it to verify the HMAC signature on each delivery from Anthropic.